**Which operations do I have to implement for Claude's file editing tool?**

*I'm writing my first handler for the Claude API and want the full list. I'm also unsure how Claude looks inside a folder.*

For the text editor tool `text_editor_20250728`, Claude names the operation in `tool_use.input.command`, which is one of four values: `view`, `create`, `str_replace` or `insert`.

Reading is covered by `view`. It takes a `path` and an optional `view_range`, and your handler returns either the file's contents or a directory listing, which is how Claude looks inside a folder. An input looks like this:

```json
{"command": "view", "path": "src"}
```

The other three commands write a file, replace a string and insert text. Verify that `path` resolves inside your project root before running any of them.